**Q: I'm following the Claude Cookbook context engineering notebook. My second session sees nothing in `/memories`. What did I miss?**

Most likely you created a new handler. In that Python tutorial (March 20, 2026), `MemoryToolHandler` is the notebook's class backing the memory tool, and a fresh `MemoryToolHandler()` starts with an empty `/memories`. The agent then has to go back to the review documents. To share notes, pass the same instance to both sessions of the notebook's `run_research_session` helper:

```python
memory = MemoryToolHandler()

memory_s1 = run_research_session(
    S1_TASK,
    memory_handler=memory,
    max_turns=15,
    label="memory/s1",
)

memory_s2 = run_research_session(
    S2_TASK,
    memory_handler=memory,  # SAME handler as Session 1
    max_turns=12,
    label="memory/s2-with",
)
```

`S1_TASK` and `S2_TASK` are the notebook's prompt strings for the initial research and the follow-up synthesis.